Going live on a Claude Platform workspace that has just had Enterprise Frontier Safeguards (beta) turned on depends on whether its bucket is shared. With a bucket that another workspace is already writing to, new objects prove nothing about your change, so consult your Anthropic account team before real traffic flows. Otherwise, note when the first new object lands under `slab/` or `safeguards-data/slab/` and hold off for 10 minutes more. The bucket in question is the one picked under **Sealed Safety Data storage**.